# Claude Code keys and slash commands for daily work

This reference is arranged by what you want to do during a Claude Code session in the terminal.

| Goal | Action |
|---|---|
| Have a file read before Claude responds | Type `@`, then the path, which tab-completes |
| Add a screenshot | Drag the image into the terminal or press Ctrl+V |
| Change permission mode | Shift+Tab |
| Read the extended thinking | Ctrl+O |
| Change thinking depth | `/effort` |
| Pick a model | `/model` |
| Copy the last response | `/copy` |
| Save the full conversation to a file | `/export` |

**Images.** Mac users press Ctrl+V too, because Cmd+V pastes text. Error dialogs, UI mockups and whiteboard photos all work as input.

**Modes.** Shift+Tab cycles through four permission modes. In `manual`, Claude Code asks before risky edits or commands. In `acceptEdits`, file edits pass while commands still need approval. In `plan`, it stays read-only, proposes a plan and waits for you to approve it. In `auto`, actions are approved automatically under a background safety check; this mode requires a supported model and is unavailable if your organization has turned it off in managed settings.

**Thinking.** Extended thinking needs no activation, since it is on by default. The reasoning is hidden in the normal view and visible in the verbose transcript that Ctrl+O opens. `/effort` moves depth up or down, and the added latency pays off for tricky debugging or architecture calls.

**Models.** `/model` opens the picker. To get the same model in every session, set a default in `.claude/settings.json`.

**Output.** The two output commands differ in scope: `/copy` sends one response to the clipboard, while `/export` writes the entire conversation to a file.